In the README of a birdwatching trip planner, each API capability gets one line, and the line for "Claude reads sighting pages" ends with a single word about data handling: "eligible". A contributor asks what exactly it is eligible for.

One word is too little, because the capability is Claude Platform's web fetch tool, and it has two separate statuses:

- **Zero data retention (ZDR): eligible.** Restrictions apply to Covered Models. Versions `web_fetch_20260209` and later are left out of Legacy ZDR and EFS ZDR by default, since they use dynamic filtering, in which Claude runs code to filter fetched content. Setting `"allowed_callers": ["direct"]` on the tool turns that filtering off.
- **HIPAA: not eligible.**

Both statuses cover the same traffic: requests to `/v1/messages` that include the `web_fetch` tool. The corrected README line gives each status, with the conditions on the first.